**HIPAA status of Claude Managed Agents? Need the short version, feature by feature if it varies.**

It doesn't vary. Claude Managed Agents, currently in beta, is not eligible for HIPAA, and that status covers all Managed Agents sub-features. No per-feature breakdown is needed.

The cause is the product's stateful design: sessions store conversation history, sandbox state, and outputs server-side, so it is not currently eligible for HIPAA Business Associate Agreement (BAA) coverage. The exception that exists for self-hosted Claude Managed Agents is about Zero Data Retention under Legacy ZDR, and it doesn't change the HIPAA status. Separately, using cloud or self-hosted sandboxes requires an organization without HIPAA readiness enabled.